At a newspaper, all outbound calls from the headline-suggestion tools pass through a proxy that checks its own token, while the Claude API behind it needs a key. Giving the client both secrets stopped working with the SDKs for API version `2026-10-21`, where a client holds one credential.

The key can travel as a manually set header. In C# v13, keep `AuthToken` and set `X-Api-Key` with `ExtraHeaders`. In Go v2 and Java v3:

```go
client := anthropic.NewClient(
	option.WithAuthToken(gatewayToken),
	option.WithHeader("X-Api-Key", apiKey),
)
```

```java
AnthropicClient client = AnthropicOkHttpClient.builder()
    .putHeader("Authorization", "Bearer " + gatewayToken)
    .putHeader("X-Api-Key", apiKey)
    .build();
```

The gateway must remove its `Authorization` header before it forwards the request, because the Claude API expects one credential for each request.